**Q: I pasted the wrong draft into a thread where Claude was working. If I edit the message, or delete my reply and the attachment, is it gone from Claude's side too?**

No. Claude Tag keeps its own session transcript on Anthropic's side, and changing things in Slack doesn't remove what the transcript already includes.

- If you edit a message Claude read, Claude receives the edit as a note, and the transcript keeps both the earlier and the edited text.
- If you delete a reply in the thread, nothing is removed from the transcript, and Claude isn't notified.
- If you delete a file you attached, the copy Claude took into the session stays with the session and its transcript.

Claude keeps responding in all three cases.